The `mcp_connection_failed_error` type on a `session.error` event tells a Claude Managed Agents (beta) developer one of two things. Either the Model Context Protocol (MCP) server could not be reached, or the organization turned off the MCP connector, the feature that links agents to MCP servers. Unreachable covers network errors, timeouts and HTTP failures unrelated to authentication. Failed authentication has a separate type, `mcp_authentication_failed_error`.